An internal tool for a furniture maker shows a live activity feed beside each product-description run. Its developer wants a line reading "spending limit lifted" whenever a teammate uncaps a run, and she has been searching the incoming events for some removed or deleted marker.

No such flag exists in Claude Managed Agents. When a session budget (the spend ceiling set at session creation) is removed with `budget: null`, the `session.updated` event reports the removal by carrying the same value:

```json
{"budget": null}
```

The feed should therefore watch `session.updated` events and treat `budget: null` as the removal. The wording of the feed line can be final, because removal is one-way: a removed budget can never be re-added to that session. A teammate who only wants more room should change the cap instead of removing it.